**Once I add a federated connection in the Claude Tag console, does Anthropic set up our cloud side too?**

No, that half belongs to your own cloud or gateway administrator. With Claude Tag's federated agent access, Claude presents a short-lived signed token, and a system you control has to be configured to accept it. The person who does this depends on the connection type:

- **Gateway**: the gateway operator.
- **AWS role or Google Cloud identity**: your AWS or Google Cloud IAM administrator.
- **Authorization server**: that server's operator.

They configure the system to trust Anthropic's issuer and to check that each token's subject belongs to your organization. The setup page for each connection type lists the values they need.